`client.UserProfiles` is the entry point for user profiles in the Claude C# SDK, where `client` is an `AnthropicClient`. It offers `client.UserProfiles.Create(...)` for making a profile, `.Retrieve(id)` for fetching one by its id, and `.List()` for listing them. User profiles are a non-beta feature. Once a profile exists, its returned id goes into the `UserProfileID` property of `MessageCreateParams`, the request type from `Anthropic.Models.Messages` that `client.Messages.Create` accepts.